**Where a bakery's software gets the most from deliberation**

A wholesale bakery's back-office tool sends four jobs to `claude-opus-5-6` through the Claude API: scaling recipes to odd batch sizes, fixing its own label-printing scripts, explaining why margins fell last quarter, and running an agent that reorders flour. The developer wonders whether letting Claude work things out first is worth it for any of them.

All four suit thinking, the work Claude does before it answers. Thinking helps most when the answer depends on steps, as in math, coding, analysis, and agent work. Recipe scaling is math, the scripts are coding, the margin question is analysis, and reordering is agent work. `claude-opus-5-6` supports thinking, which is configured with the `thinking` field. It doesn't improve every answer: a lookup or a short label, such as tagging a product "bread" or "pastry", gains little.